The Ruby SDK for the Claude API launched in beta on April 9, 2025, and Anthropic moved it to its first stable release on May 21, 2025. The Java SDK was further along at that point. It had left beta for its own first stable release on March 31, 2025, before the Ruby SDK's beta was launched.